The Tiller plugin in the Claude marketplace, which connects Claude to the transactions in a user's Tiller spreadsheet, comes with four tools. Its listing names them as follows:

- `list_categories`
- `list_spreadsheets`
- `query_transactions`
- `update_transactions`

Two of the names begin with `list_` and refer to categories and spreadsheets. The other two end in `_transactions`, one with the verb query and one with the verb update.